A graduate student's Ubuntu laptop has 8 GB of RAM and only 12 GB of free disk space. She wants to hand Claude a long research synthesis and needs to know whether the machine is ready.

The feature she wants is Claude Cowork, which handles long-running, multi-step tasks in Claude Desktop on paid plans (Pro, Max, Ultra, Team and Enterprise). On Linux, where Claude Desktop is in beta, Cowork and Unified Claude have setup requirements of their own that must be met before they can start:

- About 25 GB of free disk space, which is needed for the workspace image.
- At least 8 GB of RAM.

Her memory meets the minimum, though the workspace uses 4 GB while it's running. Disk space is the obstacle: she must clear roughly 13 GB more to reach about 25 GB free.